Identity and access management (IAM) from the cloud provider is what controls workspace access on two platforms: Claude Platform on AWS and Claude Models on Google Cloud (Anthropic managed). On both, IAM decides who can call the API in a given workspace. Administrators don't assign members to workspaces or hand out workspace roles on these platforms, and that remains true when working in the Claude Console.